Viewing a pipeline, spotting stalled deals, forecasting, planning a next step, changing deals and reaching the rest of GoHighLevel are each handled by a separate skill: `show-pipeline-board`, `find-stuck-deals`, `forecast-sales`, `plan-next-step`, `update-deals` and `more-gohighlevel-tools`. Alongside these six comes a connector to `mcp.makebox.ai`, listed as Makebox Ghl. Together they are the contents of the Sales Pipeline for GoHighLevel plugin in the Claude plugin marketplace.